The Parameter Strategy Document is the 2-page deliverable of the Parameter Fixation Strategy reference in Anthropic's bio-research plugin. Page 1, titled "Current State and Analysis," begins with a parameter inventory template. That table has rows for system, question, tool and application, the choices that define a research project, and columns for current status, strategic rationale and flexibility.